**"Last check didn't finish" twice in a row now, even after I clicked Run check. What should I look at next on our self-hosted Managed Agents risk detection setup?**

Retrying was the correct first step: for either "Failed" or "Last check didn't finish", you click **Run check** or wait for the next check. A repeat failure means it's time to investigate.

Search the server log for `call failed`. The `status` value on that line is the answer that your inference provider returned.

Then verify two things on the provider side:

- The server's inference credential can call `claude-haiku-5-5`.
- You've met your provider's requirements for risk detection.